Marcus, who runs IT for an engineering group, built an alert for changes to Claude Code remote control. It missed a change to whether remote control switches on automatically, because his filter matched only one identifier.

The Compliance API tracks two separate settings here. In the response from `GET /v1/compliance/activities`, a `ClaudeOrganizationSettingsUpdated` activity lists changed settings in its `updates` array, and Claude Code remote control has two possible entries:

- `"claude_code_remote_control_enabled"` records a change to the remote control setting itself.
- `"claude_code_remote_control_default_enabled"` records a change to the remote control auto-enable default.

In both, `current_value` and `previous_value` are optional and hold a boolean or null. Marcus should match both `type` strings in his alert so that either kind of change reaches him.